When a stage in a fixed-order pipeline becomes a bottleneck, parallel processing can be added there. When quality standards tighten, evaluation can be added to an existing agentic approach. Neither change calls for a complete rewrite, Anthropic says, because the patterns involved are modular. Anthropic describes these as the upgrade paths offered by sequential, parallel and evaluator-optimizer workflows in its March 5, 2026 article on common workflow patterns for AI agents.